# Teaching Up Versus Watering Down: A Comparison

Two rules in the social studies reference of Anthropic's `k12-lesson-differentiation` skill govern the Below tier, the version of a lesson for students below proficiency level. Rule R2 covers standard scope preservation and rule R3 covers teaching up via prerequisites. Together they separate acceptable support from a diluted assignment.

| Aspect | What the skill requires | What it rejects |
|---|---|---|
| Corroboration (comparing two sources) | Stays in play, with scaffolds | A single-source task in its place |
| Essential question | Shared by all tiers | Removed from below-level work |
| Argumentation | Kept at every level | Swapped for identification |
| Engagement | Same source context for everyone | Rich primary sources for At/Above, worksheet drills for Below |
| Scaffold | A guided SOAPS annotation frame applied to the same grade-level source task | "a shorter text / simpler vocabulary / fewer sources" |

SOAPS stands for Source, Occasion, Audience, Purpose, Subject.

The reasoning behind R2 is that the hardest cognitive demand in a standard is exactly what below-level students most need to meet with support, so it is the wrong element to cut. Every level addresses the original standard, and every element of it remains, hard cases included. Of the single-source substitution, the rule says it is "not differentiation, just a different assignment."

R2 also protects interest. All three tiers work on the same essential question and source context "with different supports, not different tasks."

R3 sets the direction of those supports. Below-level scaffolds are meant to route students up to grade-level work, and the rule states plainly that they are not "just easier." A frame that scaffolds the sourcing routine for a grade-level task passes that test, while a shorter text or fewer sources offered as the scaffold does not.